**Q: I figured the Chrome extension had its own allowance, separate from my regular Claude chats. So why did my usage drop so much after an afternoon of browser tasks?**

There isn't a separate allowance. Usage limits apply across interfaces, so Claude in Chrome counts against the same plan limits that apply to Claude and Claude Code.

Browser interactions are also more compute-intensive than regular chats with Claude, so you can expect the extension to use more of your limit. Duration adds to this: with its long-running workflow capabilities, Claude in Chrome can continue a task for an extended period, which may use more of your allocation.